**A colleague told me the Tableau plugin for Claude has tools for both the data and the image of a view, and that custom views get their own tools too. True?**

Your colleague is correct on both counts. The Tableau plugin in the Claude marketplace includes four view tools: list-views, get-view, get-view-data and get-view-image. It also includes three custom view tools: list-custom-views, get-custom-view-data and get-custom-view-image.

Both groups therefore have a listing tool, a data tool and an image tool. The difference in count comes from get-view, which belongs to the view group and has no custom view counterpart among those three tools. Tableau is the maker of the plugin.